**Preventing CSRF in a Zoom OAuth flow**

Cross-Site Request Forgery (CSRF) attacks can target OAuth flows, and the OAuth parameter that prevents them is `state`. An app sends this value along with its authorization request and checks it when the user comes back through the callback. Developers working on Zoom integrations with Claude can find the explanation in `skills/oauth/concepts/state-parameter.md`, a concept page that ships with the Zoom plugin. That partner-built Claude plugin, which helps plan, build and debug Zoom integrations, lives in the anthropics/knowledge-work-plugins repository on GitHub.